A new hire in corporate development is building her first company profile and fears leaving out a number that a senior banker will ask about. The fsi-strip-profile skill, found in the investment-banking plugin of Anthropic's anthropics/financial-services repository, gives a required checklist for a strip profile, the dense company profile used in pitch books. Financials must include revenue, EBITDA, margins (%), EPS and free cash flow (FCF) for ±3 years. Valuation must show market cap, enterprise value (EV), and the EV/Revenue, EV/EBITDA and P/E multiples. Growth is shown as year-over-year rates in percent. Ownership lists the top 5 shareholders with their % ownership. Segments give the product mix and/or the geographic mix as a % breakdown. She can run down those five groups before calling the research complete.